Managed configuration delivers an API key to Claude Desktop on third-party (3P) without the app storing it in the `configLibrary/` files or encrypting it, so the key can't become unreadable the way a key saved in the app can. Use it for Windows profiles that don't keep the user's DPAPI keys between sign-ins, where the user would otherwise enter the key at each sign-in. For users who don't have the key, deliver it through managed configuration or send an exported **JSON config** file to import. Where users type a key in, keep it somewhere they can get it again.